The portal never asked about health data, and a developer setting up a textile mill's internal loom-fault assistant wonders whether a step was skipped.

Access to Enterprise Frontier Safeguards (EFS), in beta on Claude Models on Google Cloud (Anthropic managed), requires a record that the organization doesn't process protected health information (PHI). The record can be created in two ways. When the Verification Portal asks about PHI, follow its prompts. When it doesn't, as here, ask the Anthropic account team to add the record.

One check comes first. A company that has both a Business Associate Agreement (BAA) with Anthropic and Legacy Zero Data Retention (ZDR) shouldn't confirm that its current organization is free of PHI, through the portal or through the account team. Such a company uses EFS in a new organization.